# Launch checklist for an API reseller's OAuth app

Use this list if your company passes Claude API access on to customers and Anthropic has set your organization as *limited to billing customers*. The limit belongs to Linked billing, the beta Claude Platform OAuth feature that charges requests to a customer's linked Claude organization. A user profile is the record in your organization that stands for one customer.

**Before launch, while the app's status is Testing**

- [ ] Link a user profile to the organization that owns the app, and bill trial requests to it. This is allowed only during **Testing**.
- [ ] Keep trials off real customers' profiles. Testing, evaluations, and work for other customers are your own usage and may not be billed to a customer. You may bill only the usage that the customer and their users cause in your product.

**In the request path**

- [ ] Make every model request bill a linked user profile. You can't pay for requests yourself, and the Claude API refuses any model request that doesn't bill a profile with `linked_billing_required`.
- [ ] Remove retry logic that resends a refused request with `bill_to` set to `self`.
- [ ] Confirm that each billed profile has `access_type` `passthrough`. An `application` profile produces the same error.
- [ ] Drop Message Batches, Claude Managed Agents, and billable code execution, since none of them can bill a customer.

**When the status changes**

- [ ] Turn off jobs that bill the profile linked to the owning organization. Under any status other than Testing, they get `linked_billing_required`.
- [ ] Assign an owner for billing accuracy. The Claude API can't verify that a customer directed the usage, so that duty is yours under the Linked Billing Beta Terms, accepted when you created the app.